The iterate-or-deprecate step closes the six-step enterprise lifecycle of Agent Skills, the packaged instructions that Claude uses. It sets three rules. A new version is promoted only after the full evaluation suite passes. A Skill is updated when workflows change or evaluation scores decline. A Skill is deprecated when evaluations consistently fail or the workflow is retired.